**Does the client wait longer than the product promises?**

A product built on the Claude API may aim to respond within a set time while its client code is prepared to wait, and try again, well past that point. The worst-case task then overshoots the goal for reasons outside the prompt or the model. Closing that gap starts with the Claude SDK client's timeout and retry settings, which should be reviewed against the latency target, along with the rules for which errors get retried.